**Cutover plan: moving a Claude Sonnet 5.6 deployment from Hosted on Azure to Hosted on Anthropic**

*Purpose.* The reporting service runs Claude Sonnet 5.6 in Microsoft Foundry and will adopt Agent Skills, a feature that deployments hosted on Azure don't support. Claude Sonnet 5.6 is offered under both hosting options, so the move is possible.

*Phase 1: deploy.* Create a new deployment of the model's Hosted on Anthropic version. It may live in the current Foundry resource or in a new one. This plan reuses the current resource, because that leaves the endpoint URL and authentication unchanged. A new resource would add work: the application's endpoint and credentials would both need updating.

*Phase 2: switch.* Change the service so that the `model` parameter (`Model` in C# and Go) holds the new deployment's name.

*If the switch fails.* For `Deployment not found` or `Model not found`, check three things: that the model has been deployed, that `model` contains the deployment name, and that the model or deployment is available in the Azure region in use.

*Phase 3: observe.* Each Azure tool answers one question during the cutover.

- Azure Monitor tracks API usage, latency and error rates, which shows whether requests are healthy.
- Azure Log Analytics queries and analyzes request/response logs when a failure needs explaining.
- Azure Cost Management monitors and forecasts the costs associated with Claude usage.

*Phase 4: retire.* Delete the old deployment only once traffic has moved. Until then it stays in place for any caller that still sends the earlier name.